`TryPickText` is a method on each block in `response.Content` in the Claude API C# SDK. It returns true for a text block and hands the block back through its `out` parameter, so a loop can skip every non-text block and read `.Text` from the rest. A LINQ filter, `response.Content.Select(b => b.Value).OfType<TextBlock>()`, is the other way to reach the same text.

```csharp
foreach (var block in response.Content)
{
    if (!block.TryPickText(out var text)) continue;
    Console.WriteLine(text.Text);
}
```